**Storage and session data caps for a Claude Code mod**

A Claude Code mod working with a long session sees only the most recent 4,096 entries when it calls `$.session.messages()`. Passing more than 100,000 characters of text for redaction gets the call rejected, which is the rule for `$.session.redact`. Stored JSON has a total allowance of 4 MiB, counted across everything stored and not per value, and that cap belongs to `$.store`.